If you work in an SSH or WSL session of Claude Code in the Claude Desktop app and the pull request was authored by another account, or isn't on github.com, you enable auto-merge on GitHub itself. When the pull request is on github.com and shows your own account as its author, Desktop can do it for you through the **Merge when ready** option.